Amara's payroll connector identifies each customer account by its own ID, and she wonders where to state that when she announces automatic sign-in for companies using Claude. She is declaring support for Enterprise Managed Auth, the Claude Team and Enterprise feature also called auto-connect, on her Verified listing.

In the developer portal at https://claude.ai/directory/manage, she clicks **Declare support** on the **Auto-connect** card and picks her identity sources. One setting applies when two conditions are both met: she selected **Claude-issued**, meaning Claude issues the signed identity assertions, and her server uses tenant IDs, carried as `aud_tenant`. In that case she sets **Tenant ID field in Claude-issued setup** to **Required** or **Optional**. She then enters her setup documentation's URL in **Setup guide for admins** and saves.